A freelance developer wants a finished job gone from her Claude Code session list, but its commits are work her client is paying for. Her removal attempt was refused, and she has started copying files out by hand.

Copying isn't needed. Claude Code kept the background session because its worktree holds unpushed commits that it can't confirm are saved anywhere else. The way to keep them is to push them. Once the push puts the commits on a remote-tracking branch, such as `origin/claude/fix-login` for a branch named `claude/fix-login`, she tries the deletion again:

```bash
claude rm <id>
```

The `kept` message shows the session's ID and the worktree path, and from v2.1.260 it also names the branch and the commits. She should not use the `--discard-unpushed` command that the message may offer, because it throws away the worktree and its commits.